A developer advocate has technical feedback on how clients should locate descriptions of Model Context Protocol (MCP) servers. She has been leaving scattered comments on social media and suspects the people doing the work never see them.

The MCP Server Card Working Group has two regular channels for this. It holds a Working Session every week, lasting 60 minutes, whose purpose is technical discussion and proposal review. It also has a Discord channel, #server-card-wg, at https://discord.com/channels/1358869848138059966/1399986204405141534. Her feedback concerns how a Server Card document is discovered, which is in the group's scope, so the weekly hour and the #server-card-wg channel are the places tied to that work.